A task built on the Claude API can lose time in several places: a large number of model calls, work such as slow tools between one call and the next, and long model output, thinking included. The experience also depends on what appears in front of the user during the wait. All four points are checked by an unbilled reading of one part of the codebase, the application's agent loop.